`caching` on the advisor tool definition should be chosen once and kept for the entire conversation. The field controls prompt caching of the advisor model's transcript in the Claude API's beta advisor tool, where an executor model consults a stronger advisor. Switching it off and on mid-conversation causes cache misses. Every toggle also counts as an edit to the `tools` array, and such an edit can make the next Messages API request return a 400 error.